Some of a platform's customers may still lack Anthropic's approval for zero data retention (ZDR), for example while their applications are in review, which can take several weeks. The Google Cloud project that serves these unapproved end customers must not have ZDR on it. This requirement holds for platforms whose end customers apply to Anthropic for ZDR and whose traffic runs on Claude Models on Google Cloud (Google managed).